**Q: We have a Helm install with two pods serving our Claude Enterprise MCP tunnel. How many Docker Compose hosts can we still attach?**

One. The cap is three tunnel clients for the whole tunnel, counted across all installs, with one client for each pod or host. Your two pods use two, and an added Docker Compose host runs exactly one tunnel client, which brings you to three.

The limit isn't per cluster or per deployment method. To attach two Compose hosts, lower `gateway.replicaCount` to 1 in the Helm install and apply that change, so that one pod plus two hosts stays within three.